**Q: I launch Claude Code with `--agent` so my custom agent runs as the main thread. My understanding is that the hooks and MCP servers in its frontmatter both apply in that mode now. Is that right?**

Yes, provided your version is recent enough, because the two arrived in separate releases. Frontmatter is the block of settings at the top of an agent's definition. Claude Code 2.1.116 made the `hooks:` declared there fire when the agent runs as a main-thread agent via `--agent`. Version 2.1.117 followed by loading the frontmatter's `mcpServers` for main-thread agent sessions started the same way. On 2.1.116 you would therefore get the hooks change without the MCP server change, and 2.1.117 is the first release that has both.